**Keeping variable names alive through a summary**

Summaries tend to drop fine detail, which matters for a coding agent on the Claude API whose older conversation is being compacted into a summary. The remedy is to name what is at risk in the summarization prompt, with wording such as "Focus on preserving code snippets, variable names, and technical decisions." The same approach works in other domains by listing their own fragile details. Such wording goes in the `instructions` parameter of the `compact_20260112` edit, where it takes the place of the default prompt entirely.